Confidence in a change to Anthropic's official C# SDK rests on a test that failed before and passes afterwards, together with any manual verification, and the pull request text is where a contributor reports both. That text should also explain the original problem, for which a brief before/after is useful, describe the change itself, and flag altered behaviour and unverified points. The `CLAUDE.md` file of `anthropic-sdk-csharp` lists these elements as what makes a good PR description.